**Q: After I overrode the model on a Claude Managed Agents session, it stopped following the `inference_geo` set on the agent. Bug?**

That's expected. `inference_geo` lives inside the agent's `model` object, and a `model` override in `agent_with_overrides` (the single-session override form) replaces that object in full. An override that omits `inference_geo` clears the agent's geo pin for that session, which then follows the workspace's default inference geo.

To keep the pin, or to set a different one, include `inference_geo` in the override's `model` object, where it is applied. The overridden value is validated against the workspace's `allowed_inference_geos` when the session is created, so choose a geo from that list. Omitting `model` entirely inherits the agent's model object with its pin intact.